**What scope does a Linked billing back end need?**

Creating user profiles, checking a customer's link status, and unlinking customers are all jobs for the back end of a product that uses Claude Platform's Linked billing beta. The back end does them as the OAuth app's operator service account, authenticated by a federation rule. Access to the entire Admin API, which `org:admin` covers, shouldn't be added to that rule. The scope that these jobs need is the one the rule has by default: `workspace:developer`.